A news-aggregation team describes its deployments as Kubernetes resources. One step remains manual: whenever a new headline-clustering service needs Claude API access, someone runs a SPIRE command by hand to give it an identity.

The step exists because Workload Identity Federation with SPIRE requires a registration entry for each workload that calls the Claude API. An entry maps the workload's runtime selectors to a SPIFFE ID, the identity URI that Anthropic's federation rule matches through `subject_prefix`. The direct way to make one is `spire-server entry create`.

Clusters running spire-controller-manager have an alternative. They can declare registration entries with the `ClusterSPIFFEID` custom resource instead of calling the command. This suits the team's habit of declaring resources, provided the cluster runs spire-controller-manager.